Native Office Integration is one of the specialized tools in Anthropic's Financial Analysis Solution (FAS), a foundation for building AI agents for financial services. It lets agents directly manipulate Excel models and generate PowerPoint presentations. According to Anthropic, this eliminates the manual transfer of data between AI insights and deliverables.